**Running a pasted regulatory development through regulatory-legal**

A lawyer who spots a regulatory development in a newsletter, in a legal news service or in a note from outside counsel can paste it in and have it compared against internal policies, with resulting gaps tracked. No feed subscription is needed for this to work. The regulatory-legal plugin in Anthropic's claude-for-legal repository calls this route manual entry, and the feed configuration template that its cold-start interview adds to the config marks it as enabled.